To look at how a Team or Enterprise organization is using Claude Code, start from an Owner or Primary Owner account. The entry point is the lower left corner, where the account's initials or name appear. Clicking there leads on to Analytics and then Claude Code (claude.ai/analytics/claude-code). The last step is choosing between two tabs, "Usage" and "Value", which present the Claude Code analytics for the organization.